**Renaming a connector that is already live in the Claude directory**

An organization that rebrands may want its published remote MCP server to appear under a new name in the Claude connector directory. A rename is allowed, but existing users are affected by it and the listing must be reviewed again. To make the change, the author opens the submission detail page for the listing in the developer portal dashboard (claude.ai/directory/manage) and edits the display name field.